The Cafeteria connector is listed in the Claude marketplace. It lets brand and research teams that have a Cafeteria account ask, straight from Claude, what young consumers think. The answers draw on Cafeteria's Gen Next research, where Gen Next is Cafeteria's term for young consumers, and cover brand mentions, demographics and real responses. What a team can query is limited to the responses its own organization has access to.